Every hotel that subscribes to Devraj's booking software gets its own subdomain, and new hotels sign up weekly. He can't list all those addresses in advance for his Claude connector, a remote MCP server.

The **URL pattern** option in the submission portal's **Connection** step handles this. Devraj supplies an anchored regular expression that every customer's URL has to match:

```
^https://[a-z0-9-]+\.mcp\.example\.com/mcp$
```

Each hotel's staff enter their own URL when they connect, and Claude accepts it only when it matches the expression.

Devraj must write the host part of the pattern in lowercase. Claude lowercases the host of the URL a user enters before it runs the check, so a capital letter required by the pattern's host part would never be matched. A listing that uses a URL pattern also needs the **Verified** label before publication, and its review takes longer.